**The four `reason` values of an `errored` content scan**

When the Plugins API on Claude Platform reports a plugin version's `content_scan.status` as `errored`, `reason` takes one of these values:

- `scan_invalid_archive`: the scan refused the archive or could not process it.
- `scan_did_not_finish`: the scan did not finish, or its result is no longer available.
- `scan_unavailable`: the scan could not run, or its result is unavailable at the moment.
- `null`: a compliance configuration prevented the scan.

Requests that send the `ce-plugins-2026-09-01` beta receive these values with hyphens in place of the underscores.